The alternative Haiku advisor prompt is meant for predominantly coding or write-task work, not for mixed traffic. If a Claude Haiku 4.5 executor using the beta advisor tool (which lets it consult a stronger model) combines coding with substantial lookup or retrieval, keep Anthropic's standard suggested timing and advice blocks. The other option is to gate the swap on a workload-type signal that the application already computes.